**Which history edit to fix first in a Claude API harness**

A harness, meaning the application code that builds requests, may rewrite history in several ways that each invalidate earlier `thinking` blocks on preserved-thinking models like Claude Haiku 5.5. The order of repair follows how much reasoning each cause destroys. Replay a set of test conversations, group them by the pattern diagnosed at their first break, and add up the blocks that each group lost. This priority measure is called turns of reasoning lost. The number being added is `distinct_dropped_blocks`, which the replay probe reports beside the first-break pattern in its per-conversation summary.